**Timeline of a Claude Managed Agents session**

This sequence traces one run through the statuses and events listed in the API reference of Anthropic's launch-your-agent skill.

**Creation.** A session created without `initial_events` starts as `idle`, which means waiting. One created with `initial_events` (up to 50 `user.message` or `user.define_outcome` events) is already `running`. Creation is also when an `agent_with_overrides` agent object can swap `model`, `system`, `tools`, `mcp_servers` or `skills` for this run without versioning the agent.

**Kickoff.** The skill's default first event is `user.define_outcome`, posted to `/v1/sessions/$SESSION_ID/events`. It bundles `description`, `rubric` and `max_iterations` (default 3, maximum 20). The rubric is inline text or `{"type":"file","file_id":"file_..."}`, uploaded beforehand with `POST /v1/files`; the Files API is out of beta and needs no extra beta header.

**Work.** The session is `running`, and `rescheduling` is another possible status. A running session cannot be archived until it is interrupted.

**Pause.** A `session.status_idle` event carries a `stop_reason`. With `requires_action`, the run needs an answer, such as a tool confirmation:

```json
{"type":"user.tool_confirmation","tool_use_id":"<event id>","result":"allow"|"deny","deny_message":"..."}
```

Output from a custom tool goes back in a `user.custom_tool_result` event with `custom_tool_use_id` and `content`. With `budget_reached`, the session has hit its budget and resumes once the budget is raised or removed.

**Grading.** `span.outcome_evaluation_end` reports an `explanation` and a `result`: `satisfied`, `needs_revision`, `max_iterations_reached`, `failed` or `interrupted`.

**Finish.** A `stop_reason` of `end_turn` means done, and the session returns to `idle`. The status `terminated` marks an unrecoverable error or an archived session.